**Configuration interaction audit**

The configuration interaction audit is the third and last stage of the attack surface analysis in the Claude Security plugin for Claude Code. It looks for combinations of options that silently switch off a security feature. The stage reports findings that give the exact options and values involved, and it proposes fixes in the form of patch files.